The boolean `eager_input_streaming` belongs to the optional tool definition properties of the Claude API and decides how one tool's input is streamed. A value of `true` enables fine-grained input streaming for that tool, and `false` keeps standard buffered streaming. Only user-defined tools can carry it, so Anthropic-provided server tools and client tools are out of scope. Inside a custom tool's definition it appears as:

```json
"eager_input_streaming": true
```